**Deciding whether an app should show its sources**

Dmitri leads a small team building a research helper for graduate students, which answers questions about uploaded papers using Claude on Google Cloud's Vertex AI. A teammate asks whether showing sources is worth the extra interface work.

Claude's citations feature, which shows users where in the provided documents Claude found its information, is essential in four situations: when users need to verify that information is accurate, when the app works with sensitive or important documents, when transparency about sources builds trust in the application, and when users might want to read the original source material. Dmitri's students check claims and often want to read the paper itself, so at least two conditions apply. The team adds a `title` and `"citations": { "enabled": True }` to each document block in their Python code and builds a view for the returned citations.